Writing instructions for an AI agent is new territory for the developer behind a museum's audio-guide app. She drafts guidance for tour scripts alone, rereads it, and cannot tell what is missing.

The most effective way to develop an Agent Skill, a set of instructions in `SKILL.md` that Claude loads when relevant, is to involve Claude in two roles. One instance, called Claude A, works with her to design and refine the instructions. Other instances, called Claude B, test them: Claude B is a fresh instance with the Skill loaded, and it performs real tasks such as scripting a gallery tour.

The arrangement works because Claude models can both write effective agent instructions and identify what information agents need. She drafts with Claude A, hands Claude B a real script request, watches the result, and brings what she saw back to Claude A.